**Q: A colleague says adding context to chunks made Anthropic's RAG answers 35% more accurate. Is that the right reading of the number?**

Not quite. The figure comes from the Claude Cookbook guide "Enhancing RAG with contextual retrieval" (September 13, 2024), and it measures retrieval failures rather than answer accuracy. The guide reported that Contextual Embeddings, which add relevant context to each document chunk before embedding it, reduced the top-20-chunk retrieval failure rate by 35%.

Two qualifiers matter. The measurement covers the top 20 retrieved chunks, and the 35% is an average across all the data sources that Anthropic tested, not the result for any single dataset. An accurate summary is that retrieval failures in the top 20 chunks fell by 35% on average in those tests.